**Planning a research agent on your own server**

An agent meant to gather current information has to search and fetch pages, and a self-hosted Claude Managed Agents server allows neither until someone enables it. Find out which inference provider the server runs on, since the provider determines what is on offer. The setting to look for is the one that turns on web tools; do that before you build the agent's task around searching or fetching.